**Is there a worked example of a smaller Claude model reading a pile of reports while another model writes the final answer?**

Yes. The Claude Cookbook recipe "Using Haiku as a sub-agent," written by Alex Albert and published on March 13, 2024, demonstrates this in Python. It follows an orchestrator and sub-agent pattern: one model directs the job, and separate model calls, the sub-agents, each handle one document. Claude Haiku 5.5 sub-agents extract relevant information from Apple's 2023 earnings release PDFs. Claude Opus 5.5 then synthesizes a response to the user's question and creates a graph with matplotlib to accompany it. The sample question asks how Apple's net sales changed quarter to quarter in the 2023 financial year and what the key contributors to those changes were.